**Code review: a tracing capability map that treats AWS as one platform**

A pull request adds a Python helper to an internal monitoring tool. The helper decides whether to show a panel of Claude Managed Agents session traces, collected with OpenTelemetry (OTel), the vendor-neutral tracing standard that the Claude API and the Anthropic SDK support.

```python
TRACED_APIS = {
    "aws": {"Messages API", "Managed Agents"},
}

def show_session_panel(platform):
    return "Managed Agents" in TRACED_APIS[platform]
```

**Reviewer:** The single `aws` key merges three offerings whose OpenTelemetry support is not the same. Claude Platform on AWS has tracing for the Messages API and for Managed Agents, both on all models. Amazon Bedrock and Amazon Bedrock (bedrock-runtime) have tracing for the Messages API on all models, and that is the only API listed for either of them. As written, the helper promises a session panel to Bedrock teams. Please key the map by offering:

```python
TRACED_APIS = {
    "Claude Platform on AWS": {"Messages API", "Managed Agents"},
    "Amazon Bedrock": {"Messages API"},
    "Amazon Bedrock (bedrock-runtime)": {"Messages API"},
}
```

**Author:** Done. Should I assume `Managed Agents` for platforms that we add later?

**Reviewer:** No. Managed Agents tracing is listed for exactly three platforms: the Claude API, Claude Platform on AWS and Claude Models on Google Cloud (Anthropic managed). Of those, Claude Platform on AWS is the only AWS offering. Add that entry only for these three.

**Author:** Does the map need a model dimension?

**Reviewer:** It doesn't. Each entry in the corrected map applies to all models, so the offering and the API settle the answer.